Piloting Inference hooks with a subset of a Claude Enterprise organization means sending only certain members' requests to the AI security server for verdicts. The members covered are those who have a chosen role and are also set to **Custom roles**. If you are set to **Owner** or **Primary owner**, your own requests are skipped, as are those of members set to **User**, whatever chosen roles are assigned. This scope comes from turning on **Limit by role**, then switching **Inspect** to **Only selected roles** and selecting the roles.